Workload Identity Federation is the recommended way for `ant apply` to authenticate in CI, in place of a stored API key. The identity it uses has to reach the organization and workspace recorded in `claude-lock.json`, the lockfile that tracks the Claude API resources created from your files. Credentials resolving to any other organization or workspace are refused by `ant apply`.